Retry after a malformed tool call was improved in Claude Code 2.1.251. When the model produces a tool call that is malformed, Claude Code now drops the broken output from the retry context, so the retry does not carry it along. The improvement includes sessions on Bedrock, Vertex, and Foundry.